So that a business owner can weigh a customer review and the proposed answer together, Claude presents the two as a pair. A header line carries the star rating, platform, date and reviewer, as in `★☆☆☆☆  Google · Jul 12 · Dana R.`, and the review's text follows in quotation marks. Below that comes the draft under the label `Draft reply:`, and the prompt "Post this, edit it, or skip it?" closes the block. This layout is the approval flow defined by the review-reputation skill in Anthropic's Small Business plugin.